Engagement census is the term for a check made on existing transcripts before a Claude app's scaffold instructions are edited. Scaffold instructions are the prompt lines that direct how an agent works. For each one, the developer tallies the artifacts it demands: plan-file writes, forced reasoning blocks, capped or repeated reads, per-edit suite runs or narration phrases. The raw tally then needs a correction. Every occurrence of the marker inside the prompt itself is subtracted, since static prompt text would otherwise be mistaken for the model acting on the instruction.